Effective triage ahead of routing leaves fewer tickets for a Claude-based router to classify, since self-service options resolve some issues before they enter the system. To gauge that stage, work out what percentage of potential tickets were settled this way. Between 20 and 30 percent is the goal, and the strongest performers reach 40 percent or more. That percentage is known as the self-service deflection rate.